**Q: Which services could you connect to Claude when Integrations first came out?**

At the launch on May 1, 2025, Anthropic offered Integrations, its way of connecting apps and tools to Claude, for 10 popular services. They were Atlassian's Jira and Confluence, Zapier, Cloudflare, Intercom, Asana, Square, Sentry, PayPal, Linear and Plaid. Anthropic also said at the time that more Integrations would follow from companies like Stripe, GitLab and Box, so those three were named as coming later and were not part of the starting list.